# Not missing the first notifications in an MCP App

The earliest tool-input and tool-result notifications can be lost if an MCP App's script attaches its handlers too late. For such an app (an MCP server's interactive UI inside a Claude conversation), the order in the JavaScript is: create the MCP Apps SDK's `App` client, set `ontoolinput`, set `ontoolresult`, and only then start the handshake with the host. That last step is `await app.connect()`. In the example, `show` is the UI's rendering function.

```js
const app = new App({ name: "Dice View", version: "1.0.0" });
let lastArgs = { sides: 6, count: 1 };
app.ontoolinput = ({ arguments: args }) => { if (args) lastArgs = { ...lastArgs, ...args }; };
app.ontoolresult = show;
await app.connect(); // handshake with the host
```